**Upgraded from Claude Sonnet 5 to Claude Opus 5.6 and got a 400 mentioning `thinking.type.disabled`. Bug?**

It's an intended breaking change. Claude Opus 5.6 has no way to switch thinking off, so a Messages API request containing `thinking: {"type": "disabled"}` fails with a 400 and this message:

```text
"thinking.type.disabled" is not supported for this model. Use "thinking.type.adaptive" and to minimize thinking, set "output_config.effort" to "low".
```

Remove the `thinking` field or change its type to `"adaptive"`, then set the effort level to `low` if you want as little thinking as possible. The change affects code coming from Claude Sonnet 5 and from Claude Opus 5, 4.8, 4.7, 4.6, 4.5 and 4.1.